**Does the rubric for a Claude Managed Agents outcome have to be structured JSON with scores and weights? I was hoping for something simpler.**

A Markdown list of checkable criteria works. The rubric is what the harness grades each iteration against after you send a `user.define_outcome` event, and a text rubric is passed as `{"type": "text", "content": STARTER_RUBRIC}`. Here is a Python starter for a competitor-pricing report, meant to be tuned to your job:

```python
STARTER_RUBRIC = """# Report rubric - starter, tune the criteria
- Output is a single `report.md` in /mnt/session/outputs/
- Every claim cites a source URL
- Includes a summary table with one row per competitor
- Prices are current as of the run date and each row says where it was read from
- No placeholder text, TODOs, or empty sections remain
"""
```

The five lines cover the file and its location, citations, the table's layout, the freshness and origin of prices, and completeness.